After a `claude-sonnet-5` executor has built a Go worker pool with `claude-opus-5-6` available as its advisor, a user may want one more feature. In Python, the follow-up reuses the advisor tool (beta) definition and beta header, and it extends the history with the complete assistant content followed by the new instruction. The request goes through `client.beta.messages.create`, where `client` is `anthropic.Anthropic()` and `response` is the first reply.

```python
messages.append({"role": "assistant", "content": response.content})
messages.append({"role": "user", "content": "Now add a max-in-flight limit of 10."})

tools = [
    {
        "type": "advisor_20260301",
        "name": "advisor",
        "model": "claude-opus-5-6",
    }
]

response = client.beta.messages.create(
    model="claude-sonnet-5",
    max_tokens=16000,
    betas=["advisor-tool-2026-03-01"],
    tools=tools,
    messages=messages,
)
```